**Q: I'm tidying up requests in our LLM gateway before a Claude Desktop on 3P rollout. Claude Code puts some block at the top of the `system` array. Can I strip it?**

Leave it in place. That first entry is the attribution block, which Claude Code adds to the `system` array, and on models with preserved thinking your gateway has to forward it with everything else. The requirement covers three fields: `system`, `tools`, and `messages` must reach the provider as the session sent them. On these models, the provider ties each thinking block to the content that came before it, and sessions send earlier thinking blocks back in later requests. When that content has changed, the provider can reject the request.